**Messages endpoint in the Anthropic TypeScript SDK**

The messages endpoint entered the Anthropic TypeScript SDK (anthropic-sdk-typescript) in version 0.11.0, released on 2023-12-19, and it came with streaming helpers. That release also let the client read its base URL from an environment variable. Messages reached general availability in version 0.14.0 on 2024-02-13, and that release marked the move to general availability as a breaking change.